**I've shipped plain-text resuming on the Claude API. Next sprint adds tool calls and message threads. Same code path?**

Plan for extra work. Under Resumable Messages (beta, header `resumption-2026-10-08`), tools have their own rules and message threads have theirs, so check both sets before reusing your text-only loop.

Tools show why. When a response has no `available` token and `stop_reason` is `tool_use`, you add that response's `content` to the turn's `assistant` message and then follow the client tool rules, because earlier responses in the same turn can hold tool calls too. A pause can also land inside a tool block, which appears in `incomplete_content` as `incomplete_tool_use`, `incomplete_server_tool_use` or `incomplete_mcp_tool_use`. At a `refusal` or `schema_enforcement_failed` stop, don't run the response's tool calls.